**I've used Claude on Amazon Bedrock for a long time. Isn't Claude Platform on AWS the same thing rebranded?**

They are separate services that coexist: AWS runs Bedrock, while Anthropic operates Claude Platform on AWS. Three Bedrock habits don't carry over.

Region: `AnthropicBedrock` falls back to `us-east-1`, but Claude Platform on AWS has no fallback, and a missing region throws at client construction.

Model IDs: Bedrock uses `anthropic.`-prefixed IDs, whereas Claude Platform on AWS takes bare ones such as `claude-opus-5-6`. Do not add the prefix.

Features: Bedrock's feature-availability restrictions don't apply, since the API surface matches first-party with same-day parity, apart from per-feature exceptions.

```python
from anthropic import AnthropicAWS

client = AnthropicAWS()  # needs AWS_REGION and ANTHROPIC_AWS_WORKSPACE_ID
client.messages.create(
    model="claude-opus-5-6",
    max_tokens=1024,
    messages=[{"role": "user", "content": "Hello"}],
)
```